`/litigation-legal:matter-workspace close <slug>` archives a matter in the litigation-legal plugin of Anthropic's claude-for-legal repository. It confirms that `matters/<slug>/` exists, appends a "Closed" entry with today's date to the matter's `history.md` event log, and moves `matters/<slug>/` to `matters/_archived/<slug>/`. If the matter being closed was the active one, it also sets the `Active matter:` line in the practice-level CLAUDE.md to `none — practice-level context only`.